**Q: Which value in cma-sandboxes do I paste my environment key into? I've been scrolling through the settings and can't find it.**

There isn't one. No value of the cma-sandboxes Helm chart (anthropics/anthropic-cli) holds the environment key or a private key. The chart refers by name to objects that you create in the target namespace before installing:

- the environment Secret, named by `environment.secretName`
- the dispatcher's TLS Secret, named by `tls.secretName`
- the CA ConfigMap, named by `tls.caConfigMap`

Your values file carries only those names:

```yaml
environment:
  secretName: my-environment
tls:
  secretName: my-dispatcher-tls
  caConfigMap: my-ca
```

The names above are placeholders. The chart creates none of the three objects, so all of them must already be in the namespace when you install.